# Reference card: attachment rendering in the full eval viewer

The claude-api skill's full eval report viewer (`build-report.mjs`) displays files that an eval case consumed or produced. Each file is described by an attachment entry with a `kind` and a `ref`. This card covers the full viewer only, because the lite report renders no attachments.

| `kind` | Display in `report.html` |
|---|---|
| `image`, `svg` | Inline |
| `html` | Sandboxed, scrollable iframe |
| `pdf` | The browser's native viewer |
| `json`, `text` | A `<pre>` block |
| Anything else (`file`: docx, pptx and so on) | A download chip |

Every one of these displays has a Hide/Show toggle.

**Size.** A file under about 2 MB is inlined into `report.html`. A larger file stays a download link.

**Fenced blocks.** When an assistant turn's `content` holds a fenced code block tagged `html`, `svg` or `json`, the viewer adds a "> Render" toggle to it automatically, with no work in the runner.

**Interaction between the two mechanisms.** The inline-render toggle is suppressed on any turn that already has attachments. If a turn attaches an HTML file and also quotes markup in a fenced block, the fenced block gets no toggle, and the attachment is what renders.

**One slot per artifact.** Place each output in `Turn.attachments`, the attachments list of the trace turn, a single time and let the viewer render it. Do not also save a screenshot of it as a separate file, and do not depend on a fenced block in the response text to display it. The structured slot is the single source for that artifact.